The on-call developer for a language-tutoring app learned secondhand that the company's encryption key had been switched off. No message had reached him, although a colleague found one from Anthropic in her inbox.

The app's workspace on Claude Platform uses a customer-managed key (CMEK), meaning Anthropic encrypts its data with a key the company keeps in its own key management service. Enterprise Frontier Safeguards, which is in beta, is one route to this feature. When a CMEK is revoked or disabled, Anthropic usually sends email to those members of the organization who can manage encryption keys. His colleague was in that group and he wasn't.

He can ask those members to forward the email to on-call, who then get the key re-enabled or Anthropic's access restored. The recipient differs on Claude Models on Google Cloud (Anthropic managed) and Claude Platform on AWS, where it is usually whoever completed the organization's setup.